The `anthropic` gem, Anthropic's Ruby SDK for the Claude API, reads a sign-in made with the `ant` CLI's `ant auth login` but never renews it. This holds through at least version 2.22.0. After the `expires` time shown by `ant auth status`, the gem's calls fail with a 401. The failure does not mean that the sign-in is lost, so swapping in an API key is the wrong response. Renewal takes one command:

```bash
ant models list
```